Step 4 of Anthropic's clinical-trial-protocol skill (anthropics/healthcare repository) includes a prompt for binary primary endpoints, those expressed as a proportion, success rate or response rate. Claude is told to ask the user for the expected proportion in the control group, the expected proportion in the treatment group and the study design. Each proportion is entered as a number from 0 to 1, so 60% is written 0.60.